**Two routes to an environment ID: files first, Rust second (Managed Agents)**

Anthropic's Managed Agents (beta) needs an agent and an environment before a session can start, because a session names both by ID. A Rust project can produce them in either of two ways.

The recommended route keeps both definitions out of the application. The agent and the environment are written as files, committed to version control and synced with the CLI command `ant apply`. This suits the way agents work, since an agent persists after creation and is then referenced by its ID.

The fallback is to call `create` from Rust, for projects that must build the resources in code. Those calls belong in setup, and the IDs they return are stored. For the environment, three types are imported from the `environments` module, and a cloud config wraps a limited network:

```rust
use anthropic::types::beta::environments::{
    BetaCloudConfigParams, BetaLimitedNetworkParams, EnvironmentCreateParams,
};

let network = BetaLimitedNetworkParams::new();
let params = EnvironmentCreateParams::new("my-dev-env")
    .config(BetaCloudConfigParams::new().networking(network));
let environment_id = client.beta().environments().create(params).await?.id;
```

Here `client` is an already constructed SDK client and `"my-dev-env"` is the environment's name. Any host that the agent needs to reach is listed on `network` with `.allowed_hosts([...])` before the value is handed to `.networking(...)`.

The last line reads `.id` from the response, and that value is the one to save. The agent is treated the same way: `client.beta().agents().create(params).await?.id` yields an `agent_id`, which is stored next to `environment_id`. Later code loads both values and passes them to session creation without calling either `create` method again.